Before his sales team adopts a new add-on for Claude, Tomás, who handles sales operations, likes to know what it contains and which outside service it reaches. A colleague has suggested one that brings buyer research into go-to-market work, and Tomás wants a plain inventory of its parts.

The GetWhys plugin for Claude lists two components under "What's included" on its page in the Claude marketplace. The first is a connector named Getwhys, which connects to `api.getwhys.io`. The second is a skill named `validate-gtm-output`, where GTM stands for go-to-market. Its description says it grounds go-to-market work in real buyer interviews, personas, brand voice, and messaging frameworks from GetWhys.

Tomás's inventory therefore has two lines: one connector, pointing at `api.getwhys.io`, and one skill, `validate-gtm-output`.